**Q: Before I try it, what does the finished AI policy document from Claude actually contain?**

In Claude Academy's "Generate an AI policy" example, Claude delivers a Word document with an executive summary and six policy sections:

- Governance Framework
- Data Privacy & Protection
- Appropriate Use Cases
- Staff Guidelines
- Ethical Standards
- Implementation Plans

The governance part defines roles and responsibilities, the staff guidelines give clear dos and don'ts, and an implementation timeline is included. Appendices supply templates and forms. The formatting, with a professional color palette and clear hierarchy, is meant for presenting to a board. Presentation-ready is different from legally checked: compliance varies by location, so have legal counsel review the policy before the board adopts it.